**New to this. If I point Office agents at our OpenTelemetry collector, what actually shows up? One log line per session?**

You get more detail than that. With a custom OpenTelemetry collector configured, Office agents send trace data for every user turn. Each turn arrives as a tree of spans, where a span is a record of one step and child spans sit under a parent. The tree captures the prompt, the model calls, tool executions, file uploads, and context compaction events.

Custom collectors work for Claude Enterprise organizations and for direct-provider deployments on Amazon Bedrock, Google Vertex AI, or a gateway. File upload spans appear only when users sign in with a Claude account, so direct-provider deployments don't receive them.